**Check for `None` before unpacking a click position**

Unpacking `x, y = coordinate` fails in Python when there is nothing to unpack, and a `left_click` call from the computer use toolset (`computer_toolset_20260801`) on the Claude API may legitimately leave `coordinate` out. An omitted position means clicking at the cursor's present location, so test for that case first:

```python
def click(coordinate=None):
    if coordinate is None:
        return "clicked at current cursor"
    x, y = coordinate
    return f"clicked at ({x}, {y})"

click(tool_input.get("coordinate"))
```

`tool_input` is the call's `input`. Both cases are served by the one handler, `click(coordinate=None)`.